An empty `slab/` folder and a healthy-looking status can exist at the same time in a customer-owned bucket for Enterprise Frontier Safeguards (EFS, in beta on Claude Platform). Objects in `slab/` are what show that Sealed Safety Data is being delivered, so base your decision on them. The signal that can run ahead of those objects, and that you shouldn't rely on, is the bucket's **Active** status.